**Can telemetry destination permissions be narrowed to one workspace?**

For most of them, no. Suppose a policy for Claude Platform on AWS pairs `aws-external-anthropic:ListAccountTelemetryDestinations` with a resource in this form:

```text
arn:aws:aws-external-anthropic:{region}:{account-id}:workspace/{workspace-id}
```

That ARN does nothing for the action, because it is scoped to the account. The same holds for creating, reading, updating, deleting and testing destinations, and for listing a destination's workspaces. Only `AddTelemetryDestinationWorkspace` and `RemoveTelemetryDestinationWorkspace` are exempt from account scope. For all the others, write the statement with `Resource: "*"`.